**Sometimes the usage event from my Claude Managed Agents session mentions a budget and sometimes it doesn't. What exactly is in that event?**

The event is `session.usage`, a snapshot of the session's cumulative usage and its tracked list cost. In Claude Managed Agents (beta), it carries the session's usage totals, and it carries the budget only if the session has one. That condition explains the difference you noticed.

Cumulative means that each snapshot covers the session so far, so take the most recent one as the current figure; summing snapshots would count the same usage more than once. When you read or display the budget, remember that its amount is in cents: "500" is $5.